Priya runs the monitoring stack at a logistics company. Every internal service already reports timing data to one OpenTelemetry collector, and she wants the organization's Claude activity to arrive there too, replacing a timing wrapper she wrote by hand.

The Claude API can do this through a telemetry destination, an OpenTelemetry endpoint registered for the whole organization. She creates one with `POST /v1/organizations/telemetry_destinations`. Two body parameters are required: `endpoint_url`, the base URL of her collector's OTLP/HTTP endpoint, and `workspaces`, which says which workspaces the destination covers.

```http
POST /v1/organizations/telemetry_destinations

{
  "endpoint_url": "https://gateway.example.com",
  "workspaces": {"type": "all"}
}
```

The remaining body parameters, `display_name`, `headers` and `traces`, are optional, and so is the `anthropic-version` request header. Priya can add `headers` if her collector expects authentication.